A single flow is all that the client for a self-hosted Claude Managed Agents deployment may have in its Keycloak realm, and that flow is **JWT Authorization Grant**. Three more settings go with it. **Client authentication** is turned on, the deployment's key set is imported on the **Keys** tab as a **JSON Web Key Set**, and the option picked on the **Credentials** tab is **Signed JWT**.